**From conversation content to block type in Inference hooks**

Plain wording, a tool call, a tool's output, and an attached file each have their own shape in the `messages` that a Claude Enterprise AI security server receives. Plain wording is a `text` block with one `text` field. A call is `tool_use`, with `id`, `tool_name`, and `input`, plus `tool_info` only on tool call frames. Output is `tool_result`, with `content`, `is_error`, `tool_name`, and `tool_use_id`. A file is `attachment`, with `file_name`, `media_type`, `size_bytes`, and `text`. Unrecognized types can also appear and must be tolerated.